`chatSessionRetentionDays` and `taskSessionRetentionDays`, the keys that set how long Claude Desktop on third-party (3P) keeps idle chats and tasks, take stricter effect in Claude Desktop 6.28899.2 and later. If either is set, those versions delete idle chats and tasks that earlier versions keep past the period. The app can delete many at once, shortly after it first starts on 6.28899.2 or later. Users see no notice, and deleted sessions can't be recovered. To keep some users' sessions, make the configuration change that keeps them before those users' devices update.